While writing an error handler for a hotel concierge chatbot, a developer notices two different rejections that both mention effort and wonders whether one fallback can cover them. The bot runs Claude Haiku 5.5 with no reasoning before replies.

The Claude API has two distinct 400 `invalid_request_error` responses about effort when thinking is off. The first fires when `output_config.effort` is `xhigh` or `max` on Claude Opus 5, Claude Sonnet 5.5 or Claude Haiku 5.5; lowering effort to `high` clears it. The second fires when a per-message effort change, made during the conversation, sets another level; removing that change clears it.

Adaptive thinking fixes either one, so a single fallback works: retry with `thinking` left out, or set it to:

```json
{"type": "adaptive"}
```